**Instead of approving calls by hand, can I just write "run the migration only once the tests pass" in my prompt?**

You can write it, but don't rely on it as a safeguard. Under the `auto` permission policy in Claude Managed Agents (beta), the server evaluates each call and treats your `user.message` events as intent. When such a message attaches a condition to a call, a tool result can count as evidence that the condition is met. If a test command wrongly reports success, that false result can lead the server to allow the migration.

No person reviews a call that `auto` allows, and the effects might not be reversible. When someone has to confirm the tests before the migration runs, configure `always_ask` on the tool that runs it.